Before a budget meeting, a procurement manager wants his company's Claude products ranked by what they would cost before discounts, and he has been re-sorting an export by hand. The Claude API's Get Cost By Dimension endpoint can rank the rows itself. `order_by` accepts `amount` (post-discount, pre-credit, and the default), `list_amount` (the pre-discount list price) or `time`. `order` accepts `asc` or `desc`, with `desc` as the default. Choosing a metric ranks rows by it in the `order` direction.

```http
GET /v1/organizations/analytics/cost?starting_at=2026-09-01T00:00:00Z&group_by[]=product&order_by=list_amount&order=desc
anthropic-beta: analytics-usage-cost-2026-08-24
```

Both amounts come back in fractional cents. As a beta endpoint it requires that header, along with an API key with the `read:analytics` scope or an Admin API key. It returns a 400 error to organizations with HIPAA readiness enabled.